Getting the newest version of the Claude app onto an iOS device by hand starts in the App Store. From there, a tap on your photo or the "My Account" button at the top of the screen, followed by scrolling down, reveals the pending updates. Find Claude for iOS among them and tap "Update" beside it. Enterprise plan users whose organization installed the managed version, Claude for Intune, through Intune have their update schedule controlled by IT.